Kofi is the one technical person at a new coffee subscription company. The founders want a web address to go with their emails and a link between the email system and their other software. He checks what can be set up without leaving Claude.

Migma, an email marketing plugin on the Claude marketplace, lists six tools for this kind of setup. Four concern domains:

- `migma_check_domain_availability`
- `migma_buy_domain`
- `migma_create_managed_domain`
- `migma_add_dns_record`

Two concern webhooks, which are automatic notifications sent from one system to another: `migma_create_webhook` and `migma_delete_webhook`. Judging by the names, Kofi's domain work is covered from checking whether a name is free, through buying it or creating a managed domain, to adding a DNS record. Webhooks can be both created and removed.